"Do I need a new credential, or a setting switched on somewhere?" A security analyst asks this before adding Slack conversations with Claude to the export script her team already runs.

Neither is needed. To retrieve transcripts of Claude Tag sessions started in Slack through the Compliance API, an organization uses its existing Compliance Access Key, the credential it already holds for that API. The key needs this scope:

```
read:compliance_user_data
```

Beyond that, there is nothing else to turn on. The transcripts come back from the Compliance API's remote session endpoints, using the key and scope the team already uses.

Anthropic announced this on November 3, 2026, in beta for Claude Enterprise organizations. The analyst's check is that her Compliance Access Key carries `read:compliance_user_data`.